Private channels on the Model Context Protocol (MCP) Discord server are exceptions to the public default, according to SEP-994 (created 2025-07-17). They are reserved for three kinds of matter: security incidents such as CVEs and protocol vulnerabilities, people matters such as maintainer discussions and code of conduct, and coordination that requires an immediate, focused response. All technical and governance decisions must still be documented publicly in GitHub.